**Expiry and storage of Claude Tag's GitLab token**

The GitLab personal access token for Claude Tag needs two decisions at the moment it is generated. It should receive an expiry that matches the organization's rotation policy. It should also be stored somewhere it can be retrieved, because GitLab shows the token only at creation and the admin still has to paste it into the GitLab connector.